**Worked Example: From Repository to Production with the Ankra Plugin**

Suppose a developer has a web service in a Git repository and uses Ankra, the Claude marketplace plugin for Kubernetes work on the Ankra platform. The service has never been deployed. The plugin's skills and slash commands map onto the job as follows.

The `ankra-applications` skill covers the path from source code in a Git repository to a running deployment, on a single Ankra cluster or on many. Its subject matter includes registering the application and three generated items: a Dockerfile, a chart and the Ankra Pipelines file `.ankra/pipeline.yaml`.

To ship, the developer runs this command in the repository:

```
/ankra-ship-service
```

It takes the repository's code to a live, verified deployment on Ankra Pipelines and, in the listing's words, wires "day 2".

Once a later change has been verified in staging, a different command moves it onward:

```
/ankra-promote
```

Promotion carries a verified change from dev or staging into production, across one cluster or several.

The team wants to hear about platform events in Slack, so the developer turns to the `ankra-alerts-webhooks` skill. It creates destinations, which are webhook URLs or bot channels, and routing rules that filter notifications, for instance by kind. Microsoft Teams, Discord, PagerDuty and a custom webhook are the other possible targets.

When a deployment fails, the developer runs `/ankra-triage`, which investigates a failing workload, deployment or Ankra operation and proposes the fix. For a security review there is `/ankra-harden`, a pass over the Ankra organisation's tokens, access grants, secrets and image findings.